**Q: Subagents in Claude: what are they, and where can I use them?**

Subagents are specialized AI assistants that work alongside a main agent. Each has its own context window, a custom system prompt and specific tool permissions. According to Anthropic's "Skills explained" guide of March 5, 2026, they are available in Claude Code and the Claude Agent SDK. A subagent handles a discrete task independently and then returns its results to the main agent. A code review is one such task: the subagent performs it in its own context window and hands back what it found.